**New to Managed Agents: is there an event for handing over a goal plus grading criteria?**

*Plain chat messages work, but I'd like to say "build this spreadsheet, here are the criteria, and here's a cap on iterations" in a structured way.*

That is the `user.define_outcome` event in Claude Managed Agents (beta). It states a goal through three fields: `description` says what to produce, `rubric` supplies the criteria, and `max_iterations` caps the iterations.

```json
{
  "type": "user.define_outcome",
  "description": "Build a DCF model for Costco in .xlsx",
  "rubric": { "type": "file", "file_id": "file_01..." },
  "max_iterations": 5
}
```

The `rubric` is required and can be a file reference, as above, or inline text. Leaving out `max_iterations` gives you 3, and the highest allowed value is 20. The event can also be passed in `initial_events` when you create the session.